The hostname `search.<your-tunnel-domain>` works for Claude only if a Helm-deployed MCP tunnel on Claude Platform (research preview) has an entry named `search` pointing at a live server. Each upstream MCP server gets one such entry, and the cluster must be able to reach the address listed, for example `http://search-mcp.internal:8080`. These name-to-URL pairs are written in `values.yaml` under `gateway.config.routes`.

```yaml
gateway:
  config:
    routes:
      docs: http://docs-mcp.internal:8080
      search: http://search-mcp.internal:8080
```